**Planning a second AWS region for our app. Can both deployments call their own regional endpoint with one Claude Platform on AWS workspace?**

No, a workspace is bound to a single AWS region and is reachable only through that region's endpoint. One created in `us-west-2` works through the `us-west-2` endpoint alone. For the second region's endpoint, create another workspace by calling that endpoint, since a new workspace takes the region of the endpoint used to create it.

Usage, quotas, cost, files, batches, and Skills all roll up by workspace, so the Claude Console gives you per-region breakdowns. The workspace's region doesn't pin where inference runs; the `inference_geo` parameter (Claude 4.6 and later models) or a workspace default does that.